Some sessions count as remote no matter where they execute. The Compliance API splits transcripts between local session endpoints, for sessions on users' machines, and remote session endpoints, for cases such as Cowork sessions started on claude.ai web or mobile. A Claude Enterprise integration can skip the question of location and call the remote session endpoints when the session belongs to the new projects experience.